# Direct search and dynamic filtering compared: what changes in a Claude API response

Claude's web search tool in the Messages API can run a search in two ways. In a direct search, Claude calls the tool itself. With dynamic filtering, Claude writes and runs code that filters the results before they reach the context window. Dynamic filtering requires `web_search_20260209` or a later version and is available with Claude 4.6 and later models and Claude Mythos Preview. Microsoft Foundry and Claude Models on Google Cloud (Google managed) offer only the basic `web_search_20250305` tool, without it.

**The direct shape.** The response may open with a `text` block that announces the search. A `server_tool_use` block follows:

```json
{
  "type": "server_tool_use",
  "id": "srvtoolu_01WYG3ziw53XMcoyKL4XcZmE",
  "name": "web_search",
  "input": { "query": "claude shannon birth date" }
}
```

Next comes a `web_search_tool_result` block, whose `tool_use_id` repeats that id and whose `content` lists `web_search_result` items. The answer then arrives in `text` blocks, where cited passages carry a `citations` array.

**What dynamic filtering adds.** The result blocks of the code execution tool appear in the response too. Every nested pair of `server_tool_use` and `web_search_tool_result` has a `caller` field, which identifies the code execution call that made the search. On `web_search_20260318` and later, setting `"response_inclusion": "excluded"` drops the nested pairs whose results a completed code execution call in the same response consumed.

**Result items and usage.** A `web_search_result` gives the page's `url` and `title`, its `page_age` (when the site was last updated) and `encrypted_content`, which must be passed back in multi-turn conversations. The `usage` object holds `input_tokens`, `output_tokens` and the number of searches under `server_tool_use.web_search_requests`.